After `/math-proof:siege` (math-proof plugin) proves its goal with rounds left over, the judge planning the run may see that the general case or a stronger version seems attainable in the rounds that remain. It can adopt that statement, but must list it in the ledger as OPEN under the [GOAL] tag, citing `roundN_plan` with the round's number for N, since a PROVED goal line may not exceed what the workers' result files establish. This is unavailable when the problem's own claim has been proved exactly as posed, in which case the judge concludes. The plan brief's name for the move is a raise.